**Q: A coworker mentioned "Code Mode" in Claude Code. What is it, and how is it different from how Claude normally works?**

Code Mode is an experimental Claude Code feature, off by default, that changes how Claude uses its tools. Normally Claude asks for tool calls such as Bash, Read, or Edit directly, and it reads each result before it decides what to do next. With Code Mode on, Claude writes a piece of JavaScript that makes the tool calls, and Claude Code runs that code in your session. The practical difference is that several tool calls can happen in one step, because they all sit inside the same piece of code.